A sports-analytics company writes season reviews with Claude from a Rust service and a Java service. Each contains a hand-written retry loop for reviews that stop early, and the team would like to delete both.

The Anthropic SDKs can do this work through Resumable Messages, a beta feature that continues a paused response with a resumption token. The developer passes an auto-resume helper when creating the client, with a limit on the resuming requests of each turn. For this team the names are `beta_max_resumes()` in Rust and `BetaAutoResumeInterceptor` in Java. The other languages use `BetaAutoResumeMiddleware` (Python), `betaAutoResumeMiddleware()` (TypeScript), `BetaAutoResumeHandler` (C#) and `betaresumption.WithResumes()` (Go).

In Rust and Java the helper acts on requests through `client.beta().messages()`. The API bills every resuming request, and a review can still be unfinished if the turn reaches the limit or gets no token.